`create_stream(params).accumulate()` is the Rust way to read a stream so that the Anthropic SDK's OpenTelemetry span holds the model response in content mode, the mode that includes prompts and responses in spans. It corresponds to `messages.stream()`, which has these language-specific names:

| SDK | Method |
| --- | --- |
| Go | `Messages.NewStreaming()` |
| Java | `messages().createStreaming()` |
| C# | `Messages.CreateStreaming()` |
| PHP | `messages->createStream()` |
| Rust | `create_stream(params).accumulate()` |

A stream read any other way leaves the response off the `anthropic.messages.create` span.